Saving 15% per run meant accepting 2.3 fewer points of mean F1 in one step of an effort sweep: $200 USD bought 0.827 at `medium`, and $236 USD bought 0.850 at `high`. The next step down was far steeper in both directions, with `low` costing $38 USD and scoring only 0.489. These results come from Anthropic's internal defect-search benchmark, which looks for 130 planted defects using Claude Managed Agents, and they describe Claude Opus 5.5 running with no subagents.